The keyword `await` appears twice when TypeScript code loops over the output of a Claude batch. One occurrence waits for the SDK call to resolve, and the other, in `for await`, pulls results from the resolved async iterable one at a time. Splitting the steps makes this visible. The call is `client.messages.batches.results()` of the Message Batches API, given the `id` of the created batch `messageBatch`.

```typescript
const results = await client.messages.batches.results(messageBatch.id);

for await (const result of results) {
  console.log(result.custom_id);
}
```